**Troubleshooting plugin marketplace calls in the Anthropic Python SDK (beta)**

**Symptom: code written for plugins calls `create` or `delete` on `plugin_marketplaces`, and no such method is listed.**
The two beta resources have different method sets. `client.beta.organization.plugins` has five methods. `create(**params)` (POST) and `list(**params)` (GET) use /v1/organizations/plugins, while `retrieve(plugin_id, **params)` (GET), `update(plugin_id, **params)` (POST) and `delete(plugin_id)` (DELETE) use /v1/organizations/plugins/{plugin_id}. A `BetaPlugin` comes back from create, retrieve and update, a `SyncPageCursor[BetaPlugin]` from list, and a `BetaDeletedPlugin` from delete. For `client.beta.organization.plugin_marketplaces`, the SDK lists neither create nor delete.

**Symptom: it is unclear how to read or change a marketplace.**
Pass a `marketplace_id`. `retrieve(marketplace_id, **params)` sends GET and `update(marketplace_id, **params)` sends POST to /v1/organizations/plugin_marketplaces/{marketplace_id}, and either returns a `BetaPluginMarketplace`. To enumerate marketplaces, `list(**params)` sends GET /v1/organizations/plugin_marketplaces and returns `SyncPageCursor[BetaPluginMarketplace]`.

**Symptom: code expects a single `validate` method.**
Validation is split in two. `validate_archive(**params)` posts to /v1/organizations/plugin_marketplaces/validate_archive, and `validate_repository(**params)` posts to /v1/organizations/plugin_marketplaces/validate_repository. Neither signature has a positional `marketplace_id`.

**Symptom: a validation result is handled as a marketplace object.**
Both validation methods return a `BetaPluginMarketplaceValidationReport`, a different type from `BetaPluginMarketplace`. In the lines below, `client` is an SDK client and the two dictionaries hold request parameters.

```python
marketplaces = client.beta.organization.plugin_marketplaces
archive_report = marketplaces.validate_archive(**archive_params)
repository_report = marketplaces.validate_repository(**repository_params)
```